Two developers in one company can both use Claude Code on their laptops while only one of them leaves a retrievable transcript. The developer signed in with a Claude Enterprise account produces local sessions that the Compliance API can return. The other developer's sessions go uncaptured if they are routed through Microsoft Foundry, Google Cloud, or Amazon Bedrock, or if they authenticate with a Claude Console Developer API key.